`IZoomSDKShareSource` is the Zoom Meeting SDK for Windows interface for a virtual screen share, declared in `<rawdata/rawdata_share_source_helper_interface.h>`. The Zoom plugin's example (anthropics/knowledge-work-plugins) overrides two callbacks. `onShareSendStarted` keeps the `IZoomSDKShareSender*` it receives and launches a detached thread to send frames. `onShareSendStopped` sets the stored sender to `nullptr`, which ends the loop because the loop runs only while the sender is set.

```cpp
void onShareSendStarted(IZoomSDKShareSender* pSender) override {
    share_sender_ = pSender;
    std::thread([this]() { SendShareFrames(); }).detach();
}

void onShareSendStopped() override {
    share_sender_ = nullptr;
}
```